A frontend developer, Hana, groups the rows of her agent's token breakdown into "in use" and "still available" by comparing each row's human-readable label against a list of strings she typed out. A reviewer asks whether there is a sturdier way.

There is, in the TypeScript Agent SDK. The `categories` array in the `getContextUsage()` response holds the per-category token totals, and each entry has a `kind` of `"used"`, `"free"`, `"buffer"` or `"deferred"`. These are the same values as `SDKContextUsageCategory`. Rows should be classified on `kind`, not on `name`, which is a display label. The `kind` field requires Agent SDK v0.3.268 or later.

```typescript
// q is the Query object that query() returned
const usage = await q.getContextUsage();
const used = usage.categories.filter((row) => row.kind === "used");
const free = usage.categories.filter((row) => row.kind === "free");
```